`server_tool_use` is the block type that Claude's response carries when a server-executed tool, one that Anthropic runs, is used through the Claude API. The block holds an `id`, the tool's `name` and its `input`. Its `id` begins with `srvtoolu_`, which sets it apart from calls to client tools that the developer's own code runs. A web search call looks like this:

```json
{
  "type": "server_tool_use",
  "id": "srvtoolu_01A2B3C4D5E6F7G8H9",
  "name": "web_search",
  "input": { "query": "latest quantum computing breakthroughs" }
}
```